A small team runs a help-desk bot for a bike rental shop. Its system prompt is brief and never edited, yet second turns show almost no cached tokens, and the team has spent an afternoon diffing request logs. Cache diagnostics on Claude's Messages API does that comparison for them: a request that passes the earlier response's `id` as `diagnostics.previous_message_id` is checked against the earlier request.

Their response shows `diagnostics` as `null` with `usage.cache_read_input_tokens` at zero. On a turn with a real `previous_message_id`, that pairing (low or zero reads) means the requests match but no cache entry existed to read. Two causes are possible. The entry had expired, or the prompt is shorter than the minimum cacheable length. The team can stop searching for prompt edits and examine prompt length and the time between turns instead.